`anthropic.BetaVaultCredentialNewParamsAuthUnion` starts the chain of Go SDK beta types for creating an MCP OAuth credential in a Claude Managed Agents vault. It leads to `BetaManagedAgentsMCPOAuthCreateParams` and then `BetaManagedAgentsMCPOAuthRefreshParams`, where tokens are plain strings. Updating has its own chain: `BetaVaultCredentialUpdateParamsAuthUnion`, `BetaManagedAgentsMCPOAuthUpdateParams` and `BetaManagedAgentsMCPOAuthRefreshUpdateParams`. There the tokens are wrapped in `anthropic.String(...)`.

```go
// Update chain
auth := anthropic.BetaVaultCredentialUpdateParamsAuthUnion{
    OfMCPOAuth: &anthropic.BetaManagedAgentsMCPOAuthUpdateParams{
        AccessToken: anthropic.String("xoxp-new-..."),
        Refresh: anthropic.BetaManagedAgentsMCPOAuthRefreshUpdateParams{
            RefreshToken: anthropic.String("xoxe-1-new-..."),
        },
    },
}
```